**I'm writing handlers for Zoom Video SDK for Web transcription events. From what I can tell, the enable, lock and host-disable events just pass true or false rather than an object. Correct?**

Correct. The Zoom plugin's live transcription guide, in Anthropic's knowledge-work-plugins repository, lists three transcription events whose payload is a Boolean. The `caption-enable` event fires when captions are enabled or disabled, `caption-language-lock` fires when the language is locked by the host, and `caption-host-disable` fires when the host has disabled captions.

A handler can test the value directly, as in this example for `caption-enable`:

```javascript
client.on('caption-enable', (isEnabled) => {
  if (isEnabled) {
    showCaptionUI();
  } else {
    hideCaptionUI();
  }
});
```

For `caption-language-lock`, the guide's handler names its argument `isLocked` and calls `disableLanguageSelector()` when it is true. The other two key events, `caption-message` and `caption-status`, carry payloads with several fields.